For an app to act on behalf of a Zoom user, that user first has to sign in and grant permission. The app sends the user to this address, filling in its client ID and redirect URI:

```
https://zoom.us/oauth/authorize?response_type=code&client_id={CLIENT_ID}&redirect_uri={REDIRECT_URI}
```

Once permission is granted, the user lands back at `redirect_uri`, and the URL carries an authorization code, as in `https://example.com/?code={AUTHORIZATION_CODE}`. These are the opening steps of the authorization code flow, which the Zoom plugin's zoom-oauth skill (anthropics/knowledge-work-plugins) calls User Authorization.